**TikTok for Business and the Model Context Protocol**

TikTok for Business is a plugin in the Claude marketplace. Its listing gives its purpose in one line: "Create, manage, and analyze advertising campaigns on TikTok." The component that does this work is called the TikTok for Business MCP Server.

MCP stands for Model Context Protocol, the protocol on which the server is built. The listing describes the server as "a standardized bridge" that enables developers and advertisers to connect Claude directly to the TikTok Ads platform. Two groups of users are named, developers and advertisers, and the connection runs between Claude on one side and TikTok Ads on the other.

The server presents advertising functions as tools, which are named operations that an AI agent can use. Four core functions are covered:

1. campaign management
2. performance reporting
3. audience configuration
4. creative operations

In the listing's own words, these are "reliable, production-ready tools." That description is the listing's claim about the product. The listing also states what the arrangement is for: the MCP Server allows AI agents to manage, optimize and report on TikTok advertising through simple, structured instructions.

The tagline and the longer description use slightly different verbs. The tagline speaks of creating, managing and analyzing campaigns, while the description of the server speaks of AI agents managing, optimizing and reporting on TikTok advertising.